How far an on-call setup with Anthropic's oncall-kit has progressed is read from the files on disk. A passed replay with routines still uninstalled points to Phase 4 (Install). A finished `ONCALL.md` without `eval/replay-results.md` points to Phase 3 (Validate). Existing drafts alongside empty `{{...}}` policy blanks in `ONCALL.md` indicate Phase 2 (Interview), while a `STACK.md` with no draft reference files indicates Phase 1 (Mine). If `STACK.md` itself is absent, setup begins at Phase 0 (Discover). Claude is told to make this check by the kit's `oncall-setup` skill.